**Six ordered steps behind Change workspace**

**Change workspace** sets a new default workspace for a Linked billing app (beta), the place where requests with customers' own access tokens run. Follow this order:

1. Confirm that the operator service account is a member of the new workspace.
2. On the **Client authentication** tab, click **Change workspace**, select it, and click **Save**.
3. Wait a few minutes.
4. Refresh the OAuth tokens of every customer who has a refresh token.
5. Have the other customers approve again with the same scope.
6. Archive the earlier workspace if it's unneeded. Doing so sooner revokes its customers' OAuth tokens.